**New Claude versions and past coursework**

When Anthropic ships a new version of Claude, people who finished a Claude Academy course earlier aren't required to re-certify. Their award documents completion of the course as it stood at the time, and anyone viewing the verification page can see the date of issue. Retaking a course after a substantial update is optional. This holds for as long as the learner has the award, because a completion badge doesn't expire.